# Code review: tool settings for a Managed Agents agent

Under review is the `tools` array of a Claude Managed Agents request to `POST /v1/agents` (beta, sent with `anthropic-beta: managed-agents-2026-04-01`). The same request defines one MCP (Model Context Protocol) server named `tracker` in `mcp_servers`.

```json
[
  {
    "type": "agent_toolset_20260401",
    "configs": [
      {
        "name": "web_search",
        "allowed_domains": ["https://docs.example.com:443"],
        "blocked_domains": []
      },
      {
        "name": "web_fetch",
        "url_sources": {
          "user_input": {"type": "only", "tools": []},
          "server_tool_results": {
            "type": "only",
            "tools": [{"type": "tool_reference", "name": "Web_Search"}]
          }
        }
      }
    ]
  },
  {"type": "mcp_toolset", "mcp_server_name": "issues"}
]
```

**Two domain filters.** The `web_search` tool takes `allowed_domains` (keep only results from these hosts and their subdomains) or `blocked_domains` (never return them), and using both is not permitted. The empty array is a second fault: empty lists are rejected. Delete `blocked_domains`.

**Hostname format.** Drop the scheme and the port, leaving `docs.example.com`. A path suffix would be fine for `web_search`, unlike the `web_fetch` domain lists, which take no path. The ceiling is 64 entries per list.

**`user_input`.** This field decides whether `web_fetch` may fetch URLs written in user messages, and it has no `only` or `except` variant. The choices are `"all"`, which is the default, and `"none"`, either as strings or as objects like `{"type": "none"}`.

**Letter case.** A `tool_reference` name (1 to 128 characters) is compared exactly. `Web_Search` is not `web_search`, so change it to lower case.

**Server name.** `mcp_server_name` is required on an `mcp_toolset`, allows 1 to 255 characters, and must match a server name in `mcp_servers`. Replace `issues` with `tracker`.